# How the origin of a message limits Claude Code's slash commands

A Claude Code session can receive input from several places: its terminal, the Claude apps, Remote Control (a phone or browser connected to a session running elsewhere), a message relayed from a Slack, Teams or project thread, or a program such as a cloud scheduled task. Some commands respond according to which channel delivered them.

`/recap`, which summarizes the session, draws its line between your own input and everything else. Claude Code can't tell whether a relayed or automated message came from the person whose account runs the session, so it replies with a notice that starts `/recap only runs when you ask for it yourself in this session`. A relayed message gets that notice even if you typed it yourself. The summary is available when you open the session and run the command in its terminal, the Desktop app, the mobile app, at claude.ai/code, or over Remote Control.

`/output-style` is stricter. It limits both relayed messages and Remote Control turns from the mobile app or web to built-in styles, such as `/output-style concise`, because those turns may not come from the account owner. A custom style name is treated like an unknown name, and the reply carries the notice `Custom output styles can't be selected over Remote Control or from a relayed message.`

`/skill-doctor` withholds its skill usage report over Remote Control altogether and answers `Skill usage reports are not available on this connection.` The report requires running `/skill-doctor` in the terminal, or `claude -p "/skill-doctor"`, on the machine that hosts the session.